**From silent declines to visible notices in the Claude Code VS Code panel**

An MCP server's request for input that the VS Code panel couldn't display used to be declined with no word to the user. It now produces a notice. Two other situations gained notes at the same time: overwriting a file the editor is unable to show is flagged on the diff tab and on the permission prompt, and a reply from a fallback model is marked in the conversation. All three arrived in the VS Code extension with Claude Code 2.1.333.